**Forty lookups for one shortlist**

A travel agent built on the Claude API searches flights, fetches fare details for each hit, checks baggage rules for each fare, and finally presents three options. Every intermediate response lands in the context, although only the shortlist matters.

Programmatic tool calling is designed for chains like this. The tool calls run from code, and only the filtered result enters the context. In the travel case, the code would loop through fares and baggage rules and hand back just the qualifying flights.

The condition is that the intermediate results don't matter in themselves. Its documentation reports 24% fewer input tokens on agentic search benchmarks, with a higher score. That figure is directional for any other workload, so the developer should confirm the effect on cost and quality with the travel agent's own eval.